On day one of a weekend hackathon, a student building a campus lost-and-found agent in TypeScript hears that the hosted agent product is still in preview and starts hunting for switches to turn on in code.

Little needs turning on. Claude Managed Agents, which runs the agent loop on Anthropic's orchestration layer and executes tools in a container per session, is in beta, and beta headers enable its features. The Anthropic SDK sets the required ones automatically: `managed-agents-2026-04-01` for agents, environments, sessions, vaults, deployments and deployment runs, and `agent-memory-2026-07-22` for memory stores.

The exception appears when the app lists one session's files. Filtering by `scope_id` requires `managed-agents-2026-04-01`, which `client.beta.files` does not add:

```typescript
client.beta.files.list({
  scope_id: session.id,
  betas: ["managed-agents-2026-04-01"],
});
```